# Design note: a usage and spend dashboard on the Anthropic Ruby SDK

**Goal.** An internal dashboard shows usage, cost and spend limits for an organization. This note records which releases of the Anthropic Ruby SDK the design relies on.

**Reports.** The dashboard reads the usage and cost reports by dimension. They were added in 2.2.0 (2026-10-23), which marked the older reports as legacy, so no new screen should be built on those. Views by parent organization use the filtering and grouping that 2.7.0 (2026-11-09) added to the usage and cost reports. The message threads support that also shipped in 2.2.0 is out of scope.

**Analytics pages.** Since 1.81.0 (2026-10-20), analytics report pages carry `data_refreshed_at` and `has_more`. We display the first and use the second when paging.

**Spend limits.** List spend limits gained a `workspace_id` filter and the `usage_tier` scope type in 2.0.0 (2026-10-21). For a Console organization, the usage-tier spend cap has been returned as a read-only spend limit since 1.80.0 (2026-10-15), so that row gets no edit button.

**Claude Tag panel.** For Claude Enterprise organizations, Claude Tag endpoints arrived in 2.3.0 (2026-10-23). The panel uses the Claude Tag metrics that 2.8.0 (2026-11-10) put into the analytics summaries and users reports. Editing settings, such as `reply_mode` for Slack channels (2.8.0) or a Bundle's instructions through Update Bundle (2.9.0, 2026-11-16), is deferred.

**Decision.** The minimum version is 2.8.0.

**Risks.** The breaking change in 2.0.0, support for API version 2026-10-21, falls inside the upgrade. Services that share the SDK and stream responses must also expect server-sent events with unrecognized names, which the client began yielding in 1.81.0. They may adopt the Messages `speed` parameter and `usage.speed` from 1.80.0 separately.